A data analyst at a university lab is designing a database table to hold details about the lab's Anthropic API keys. Before she writes any import code, she wants to know which columns a lookup could fill.

The Admin API's Retrieve API Key endpoint, `GET /v1/organizations/api_keys/{api_key_id}`, returns one key's information when called with an Admin API key. Its example 200 response contains eleven top-level fields: `id`, `created_at`, `created_by`, `expires_at`, `key_type`, `name`, `partial_key_hint`, `principal`, `scope`, `status` and `type`.

In that example, eight of the fields are strings. The other three, `created_by`, `principal` and `scope`, are nested objects, so she will either flatten them or store them as JSON. Her table needs no column for the secret, because the endpoint never returns it; `partial_key_hint` holds only a truncated fragment such as `sk-ant-api03-R2D...igAA`.